The Zapier for Sales plugin for Claude handles calls and texts through Zapier. Its Claude marketplace listing names four services for this purpose: Quo, Twilio, RingCentral and Aircall. Calling and texting sit alongside the plugin's work on leads and deals in CRMs (customer relationship management systems) such as Salesforce and HubSpot, which includes texting new leads within minutes.